Production requests should keep running the same files even after a teammate uploads an update to a custom Agent Skill. On the Claude Messages API you get that by naming a specific `skver_...` ID, which is generated automatically and returned when the version is created. For development, `"latest"` follows the newest upload instead. Both go in the `version` field of the `container["skills"]` entry, as this Python example shows for a pinned version:

```python
import anthropic
from anthropic.lib import files_from_dir

client = anthropic.Anthropic()
new_version = client.skills.versions.create(
    skill_id="skill_01AbCdEfGhIjKlMnOpQrStUv",
    files=files_from_dir("financial_skill"),
)

container = {
    "skills": [
        {
            "type": "custom",
            "skill_id": "skill_01AbCdEfGhIjKlMnOpQrStUv",
            "version": new_version.id,
        }
    ]
}
```